Setup is one cost spread over however many units are ordered, so a larger quantity carries less setup per piece. That spreading is, in the words of the instructions, "the entire reason unit price drops with volume." To keep the gap between prices explicable, setup amortization is worked out afresh for every quantity the customer requested, and the per-unit setup share is displayed at each one. The claim and the procedure come from quote-build, the skill for make-to-order quotes in Anthropic's Claude for Manufacturing plugin.